To write to or phone a contact with wording based on what that person has really done, a user of the Common Room plugin for Claude can have an email, a call script, or a LinkedIn message drafted. The plugin's Claude marketplace listing describes such drafts as "grounded in a contact's real activity and signals" and gives the feature the name Compose Outreach.